**Q: How do I load my long system prompt into Claude's cache before the first real user shows up?**

That is pre-warming, which moves the cost of a cold (uncached) prefix off the user's path. At startup, or on a timer inside the cache's lifetime (five minutes by default), send the shared prefix with an explicit cache breakpoint on its last block and `max_tokens: 0`, so the model writes nothing. Use the same model, thinking configuration, and effort as the traffic that follows. A `max_tokens=0` request can't stream, so the Claude Cookbook (November 2, 2026) sent it with `messages.create`. In the Python SDK, with those settings in the dict `settings`:

```python
system = [{"type": "text", "text": prompt, "cache_control": {"type": "ephemeral"}}]
request = settings | {
    "max_tokens": 0,
    "system": system,
    "messages": [{"role": "user", "content": "warmup"}],
}
client.with_options(max_retries=2).messages.create(**request)
```